"Uninstall" removes an app that was installed from an artifact with Claude Desktop's beta Install as app feature. Go to File > Apps, select the app, and select "Uninstall." On macOS the app moves to the Trash, and on Windows its shortcuts are removed. An app kept in the Dock or pinned to the taskbar or Start has to be removed there too. Uninstalling removes the permissions that were allowed but doesn't delete the artifact. If the artifact is deleted, taken down, or no longer shared with the user, Claude usually offers to uninstall the app when it's opened.